Claude's Support team handles Google Workspace SSO/SCIM email mismatch cases for Enterprise plans and Console organizations using SCIM provisioning in four situations: the SCIM and SSO attributes appear identical but people still cannot access their seats; the admin needs confirmation of the email Claude recorded during SCIM provisioning for specific people; ghost accounts (wrong-email seats) or rogue free organizations need cleaning up; or people hit an out-of-seats error despite available contracted seats. The request should include the organization's domain, the affected person's email and screenshots of the attribute mappings.